**After a classifier refusal, does the message telling Claude Opus 5.6 about it always go in a fresh turn?**

Not always. The note in question is the one opening "Your response above was stopped by a safety classifier — this is not a tool or API error," which makes Claude Opus 5.6 less likely to call the refusal a mistake. Its position depends on whether your application kept the response that ended with `stop_reason: "refusal"`.

If you kept it, send a new `user` message after it. Begin that message with an error `tool_result` block for each tool call that didn't run, so two unexecuted calls need two blocks, and follow them with the note.

If you kept none of it, append the note as a `text` block at the end of your last `user` message.